Threshold compaction, a Claude Platform beta, extends effective context length by summarizing older context automatically, and two workloads benefit most. In chat-based, multi-turn products, it lets users stay in one chat over a long period of time. In task-oriented prompts that need a lot of follow-up work, often tool use, it helps when that work might exceed the context window.